`AnthropicGoogleCloud` is the Python SDK client for Claude Models on Google Cloud (Anthropic managed). It replaces `AnthropicVertex`, the client for Claude Models on Google Cloud (Google managed), when you migrate. Both are imported from `anthropic`. The new client reads your project and workspace ID from environment variables, so you don't pass them at creation:

```python
from anthropic import AnthropicGoogleCloud

client = AnthropicGoogleCloud()
```

These lines take the place of `from anthropic import AnthropicVertex` and `AnthropicVertex(project_id=project_id, region=region)`.